An administrator who wants a domain rule for web fetch to hold in Claude Desktop chats, in tasks, and in Code sessions needs v20.24353.0 (2027-01-05) behavior, since that release extended the rule to all three. The rule is written as a `WebFetch(domain:…)` entry, and it goes in the managed configuration key `disabledBuiltinTools`.